To help Claude work effectively on complex projects, one toolkit in the Claude plugin marketplace takes advantage of the relational structure of code. That claim appears on the marketplace page for Serena, a semantic code analysis MCP server whose tools retrieve and edit code at the symbol level. The page also characterizes the way the plugin interacts with a codebase as token-efficient.